**Q: I've seen DPIA MANDATORY listed as an outcome of use-case-triage in the privacy-legal plugin. How is that different from an ordinary assessment being required?**

DPIA MANDATORY means that a regulatory regime itself requires a data protection impact assessment. The use-case-triage skill, in the privacy-legal plugin of Anthropic's anthropics/claude-for-legal repository, describes this as a harder bar than PIA REQUIRED, its classification for cases where a privacy impact assessment is needed. Involvement of the DPO (data protection officer) or GC (general counsel) is likely. For this classification, the skill tells Claude to research the applicable regime's trigger and to cite primary sources.